**Organization analytics in the Anthropic Go SDK**

The Anthropic Go SDK (anthropic-sdk-go) gathers an organization's analytics under `client.Organization.Analytics`. Seven resources hang from it: Summaries, Users, Apps.Chat.Projects, Connectors, Plugins, Skills and Artifacts. Each one offers a `List` method, and all seven methods share a pattern. They accept a `context.Context` and a params struct, issue a GET request to a path beneath `/v1/organizations/analytics/`, and hand back two values: a `*pagination.PageCursor[...]`, which is the SDK's generic page type filled in with an item type, and an `error`.

Three of the resources show how the names vary within that pattern.

Summaries are requested with `client.Organization.Analytics.Summaries.List`, which takes `anthropic.OrganizationAnalyticsSummaryListParams` and reaches GET /v1/organizations/analytics/summaries. The items on its page have the type `anthropic.AnalyticsSingleDayActivitySummary`.

User analytics come from `client.Organization.Analytics.Users.List`. Its params type is `anthropic.OrganizationAnalyticsUserListParams`, its route is GET /v1/organizations/analytics/users, and the result is a `*pagination.PageCursor[anthropic.AnalyticsUserActivity]`.

Chat projects sit deeper than the rest. The Go selector runs through `Apps` and `Chat` before `Projects`, and the URL mirrors that nesting as /v1/organizations/analytics/apps/chat/projects. The params type spells out the same chain, `anthropic.OrganizationAnalyticsAppChatProjectListParams`, while the item type is the shorter `anthropic.AnalyticsProjectActivity`.

In the code below, `client` is the SDK client and `ctx` is a `context.Context`:

```go
var summaryQuery anthropic.OrganizationAnalyticsSummaryListParams
summaries, err := client.Organization.Analytics.Summaries.List(ctx, summaryQuery)
// *pagination.PageCursor[anthropic.AnalyticsSingleDayActivitySummary]

var userQuery anthropic.OrganizationAnalyticsUserListParams
users, err := client.Organization.Analytics.Users.List(ctx, userQuery)
// *pagination.PageCursor[anthropic.AnalyticsUserActivity]

var projectQuery anthropic.OrganizationAnalyticsAppChatProjectListParams
projects, err := client.Organization.Analytics.Apps.Chat.Projects.List(ctx, projectQuery)
// *pagination.PageCursor[anthropic.AnalyticsProjectActivity]
```